**Two AWS options for Claude Desktop: Claude Platform on AWS and Amazon Bedrock. Which one if AWS has to be the only party processing our data?**

Use Amazon Bedrock. In Claude Desktop on third-party (3P), the deployment mode that sends all model inference to a provider you configure, Bedrock is the choice when AWS must be the sole data processor, and Amazon Bedrock governs data handling there. Claude Platform on AWS doesn't meet that requirement: on that provider, your users' conversations are sent to Anthropic and governed by Anthropic's Commercial Terms of Service, even though your workspace has an AWS region.